**Planning a maintenance window for an EFS bucket**

Budget up to 15 minutes of waiting after any policy edit when you schedule the creation of a Google Cloud bucket for Enterprise Frontier Safeguards (EFS), a beta feature. That is how long a change may need before Google Cloud enforces it. The edits in question come from the first step of the customer-owned storage setup, ahead of the apply: checking your Google Cloud organization policies so that the setup file is allowed both to build its resources and to grant Anthropic bucket access.